**Checklist: does an email-logging request match crm-autopilot's happy path?**

The crm-autopilot skill, in the small-business plugin of Anthropic's anthropics/knowledge-work-plugins repository on GitHub, documents a happy-path case for logging email to HubSpot. Built on invented sample data, it shows an existing contact, a deal that resolves without ambiguity, and an activity that logs cleanly. The checks below compare a request with that case.

**Does the wording point to email?** In the example the user says "Add this thread to the deal", and the phrase "this thread" selects the email path. The skill then reads the thread to collect its subject, its most recent message, and the email address of the primary external contact.

**Is the contact already in HubSpot?** The skill searches HubSpot for that address. The sample address, `sarah.lin@acme.com`, belongs to an existing contact, so no creation flow is involved.

**How many open deals are associated to the contact?** The deal is found through the contact: after the lookup, the skill finds the open deals associated to that person. Exactly one open deal, as with "Acme Q2 Expansion" in the sample, gives an unambiguous match and removes the need for a fuzzy match.

**Is the subject line descriptive?** A subject such as "Acme Q2 pricing follow-up" can be used unchanged as the activity title.

**Does the summary stick to decisions and numbers?** The example logs the confirmed 50 seats at USD 360/seat and the signed SOW expected Friday, and leaves out the full transcript of the thread.

The last four checks correspond to the four things the example names as making it the happy path.